Input fidelity is the criterion by which `/claude-api build-eval`, the workflow for building an eval of a Claude-powered application, orders the places test inputs can come from. Production transcripts or logs sit at the top. Bug reports and support tickets follow, then examples the developer writes by hand, and last come inputs synthesized from the codebase. The workflow moves down the ranking and stops at the first source that passes two tests: it is available, and the app's owner is comfortable using it.